Before a wind-farm maintenance planner on Claude Opus 5.5 hands Claude a new work-order tool, its developer wants to know what restarting the conversation will cost.

The planner runs on a Messages API message thread, a beta feature (header `message-threads-2026-08-12`) that keeps the conversation on the server. Different `tools` or a different `system` prompt require a fresh create request with the whole history. On Claude Opus 5.5, that change makes existing `thinking` and `redacted_thinking` blocks invalid and can trigger a 400. The remedy is to strip all of them first, as in this Python filter over the application's own copy:

```python
def without_thinking(blocks):
    return [b for b in blocks
            if b["type"] not in ("thinking", "redacted_thinking")]
```

The filter runs on the content blocks of each stored message. The cost is that Claude Opus 5.5 replies without the reasoning those blocks held.